Your application may treat a high-risk denial differently from a denial in which the server reached no determination, and it may store that distinction for later audits. Claude Managed Agents supports both needs with a machine-oriented value on tool calls that the server evaluated under the `auto` policy and then paused or denied. That value is `reason_code`, seen as `high_risk` or `indeterminate` inside the event's `evaluation` object. Keep it out of anything that end users read.